**When I read a policy attestation back from a user profile, how do I tell how it was established?**

Look at its `type`. In the beta User Profiles API of the Claude API, `BetaUserProfilePolicyAttestation` describes a recorded policy attestation together with how the platform established it, and `type` is the discriminator. The three values are `list`, `policy` and `unspecified`. The type is a union of `BetaUserProfilePolicyAttestationListMatch`, `BetaUserProfilePolicyAttestationDefinition` and `BetaUserProfilePolicyAttestationUnspecified`. More types may be added later, so code that parses these attestations should treat a `type` it does not recognize as `unspecified`.